`/v1/models` gained lifecycle stage fields and a lifecycle filter in version 0.132.0 of the Anthropic TypeScript SDK, released on 2026-10-07. That version also added `line` to model objects. Model capabilities grew in the same release to include web search support, code execution support and `disabled` among the thinking types. Version 0.135.0, dated 2026-10-15, then added `between_tools` to those thinking types.